`server_timeout_minutes` takes an integer from 15 to 60, sits at the top level of the request, and needs the Resumable Messages beta header, `resumption-2026-10-08`. It shortens the server timeout, meaning the time the API works on one request, from the 60-minute default. Only part of that range suits Claude Models on Google Cloud (Anthropic managed). Values from 15 to 29 are the ones to use there, so the turn can pause before the 30-minute point at which a request can end without a resumption token.

```json
"server_timeout_minutes": 29
```